**Output tokens went up and cache hits went down after we enabled `drop_block` on the Claude API. Related?**

Both are known costs of it. The beta setting `prefix_mismatch_behavior: "drop_block"` keeps a request succeeding when a replayed thinking block fails the prefix check, meaning the conversation before the block was changed. The edit itself remains. The model can spend more output tokens working out reasoning it can no longer read, and if something changes on every turn, it can pay that on every turn. Dropping also invalidates the prompt cache from the first dropped block onward. Output quality and latency can be affected too. Find the code that edits the history and fix it.